# Upgrading self-hosted Claude Managed Agents when models run on Amazon Bedrock

Consider a deployment on 0.16.0 that sends model calls to Amazon Bedrock and reaches its secret manager through `AWS_ENDPOINT_URL`. Four of the changes on the way to 0.20.0 can touch it.

The first concerns startup. For any upgrade from 0.17.0 or earlier, 0.20.0 doesn't start when a secret manager address begins with `http://`, and that rule covers variables such as `AWS_ENDPOINT_URL`. The address must use `https://`. An `issuer_url` on plain HTTP blocks startup as well and must be moved to HTTPS.

The second is output size. Requests for 128,000 output tokens on `claude-opus-4-6` or `claude-opus-4-7` may be refused or throttled by Bedrock or by a model gateway. Where that happens on an upgrade from 0.16.0 or earlier, add this value for those models under `models.settings`:

```yaml
max_tokens: 64000
```

Fast mode is the third. After 0.16.0, agents that use it with any model on Bedrock have to meet the fast mode requirements. So do agents on Microsoft Foundry or a `bedrock-invoke` model gateway, and agents on Claude Opus 4.8. Until an agent qualifies, it can't be saved, a session's model can't be overridden with fast mode, and the existing agent runs at standard speed without an error.

The last change depends on whether the inference path accepts compaction requests. If a model gateway, proxy, or inference provider refuses them, long sessions fail after an upgrade from 0.17.0 or earlier. The remedy is `compaction.summary_triggers`, where you list each model ID with a token count equal to 60% of its context window. For a context window of 200,000 tokens, that count would be 120,000.